**Q: I had an agent in an isolated worktree try to track down a regression with `git bisect run`, and Claude Code refused it. Which git commands are off limits in that mode?**

Claude Code 2.1.325 (November 13, 2026) tightened worktree isolation. After that release, an isolated worktree session or agent was refused these commands:

- `git bisect run`
- `git maintenance register` and `git maintenance start`
- `scalar`'s set-up commands

The refusal isn't a dead end for the agent, because the same change had Claude Code tell the session or agent what still works. The rule covered both isolated worktree sessions and isolated worktree agents, so your bisect attempt hit it as designed.